**Q: Surely I don't need to mention animations when I ask Claude for a landing page? I assumed that was implied.**

Don't count on implication. If you want animations or interactive elements from a current Claude model, request them explicitly. This is one of the adjustments to make when migrating a prompt that was written for an earlier Claude generation: name the specific features in the prompt itself. For a landing page, that might look like this:

```text
Build a landing page for a bike shop. Animate the hero section when the page loads, and add an interactive image carousel.
```

Review your older prompts for features you expect but never wrote down, and add a plain request for each one you want.